Minutes after publishing version 1.0.0 of her recipe-search Model Context Protocol (MCP) server, Yasmin spots a typo in its listing. She fixes the text locally and looks for a way to overwrite what she just published.

The MCP Registry (in preview) does not allow that. Once a version is published, its metadata is immutable, similar to how npm treats published versions. The way to update a server's metadata is to submit a new `server.json`, the file that carries that metadata, with a unique version string.

Yasmin corrects the typo in `server.json`, changes the version to a string she has not used before, such as 1.0.1, and submits the file. The metadata for 1.0.0 stays as it was published, and the corrected text appears under the new version.